**Measuring how well a vendor delivers**

To gauge a vendor's performance, a reviewer can check whether it meets its service level agreements (SLAs), how fast its support responds, how reliable the service is and how much uptime it achieves, how regularly new features arrive, and how satisfied customers are. Those five measures are the performance metrics in the evaluation framework of `/vendor-review`, which ships in the Operations plugin of Anthropic's GitHub repository anthropics/knowledge-work-plugins.